After Claude fixed everything his reviewers asked for, Daniel, a technical writer, noticed that several discussions on the page were still open. The page is a Claude Code artifact, a live web page published from his session to claude.ai, and this behavior is expected. In Claude Code (v2.1.221 or later), Claude can reply to or resolve only a comment thread that he activated, either by sending a comment with **Send to Claude** selected or by mentioning `@claude`. Threads that nobody activated stay open until a person resolves them on the page.

Daniel can resolve those threads himself in the browser, or activate one so that Claude can answer there. When a reply comes from his session, people reading the thread see his name on it in the form `Claude · via <your name>`.